**Worked example: a rejected token, a fresh start and a resumed run with /math-proof:solo**

Suppose a user wants the solo skill of Anthropic's math-proof plugin for Claude Code to work on a geometry problem whose first words are "AB=5". The command has the form `/math-proof:solo <problem statement, or the path of a file holding it>`, optionally preceded by `DIR=run-directory`.

**First attempt.** The user pastes the problem as text. The leading token AB=5 has two capital letters and a whole-number value, so it fits the NAME=value pattern of a setting. Solo accepts only DIR=path before the problem, and round and wave settings belong to /math-proof:siege. The skill has Claude explain this in one sentence, add that the problem can be supplied as a file path if the token is part of it, and stop.

**Second attempt.** The user saves the problem to a file and picks a directory, quoting it because of the space:

```
/math-proof:solo DIR="geometry run" triangle.md
```

Had DIR been omitted, the run would use ./math-proof-solo under the current directory. The skill now has Claude work in stages: near the start of each message, ahead of any long derivation, it writes its plan and the exact statement being attempted to DIR/notes.md, then appends each concrete intermediate result once found.

**Third attempt.** The session ends before the proof is finished, and the user repeats the same command. Because notes.md exists and DIR/problem.md matches the file, Claude is to continue from the last recorded point. If the directory held another problem, or the notes and proof.md recorded a complete solution, Claude would stop and mention `DIR=<another directory>`.